The "Memory" option in Claude's "+" menu lets a user switch memory off for a single conversation, as long as it is turned off before the first message is sent. Claude then won't use memory or add to it in that chat. This differs from an incognito chat, a temporary conversation saved to neither history nor memory. A chat with "Memory" turned off stays in chat history, and Claude can still find it when searching past chats from the user's other conversations.